`try_next()` on a Claude Managed Agents (beta) session's server-sent events (SSE) stream in Rust can stop delivering before the agent's turn is over, in either of two ways. The stream can simply end, which exits the `while let` loop below, or the call can fail, which `?` propagates as an error.

```rust
let events = client.beta().sessions().events();
let mut stream = events.stream(&session.id).await?;
while let Some(event) = stream.try_next().await? {
    // handle the event
}
```

Both cases have one recovery: open the stream again and catch up from the session's event history.